Spotify was building a chain of attribution to tie AI-driven productivity to user value and revenue, Niklas Gustavsson told Anthropic's Boris Cherny on Office Hours. The idea begins with engineers' deliverables, namely pull requests (PRs) and deployments, which connect to what Spotify calls a "work item," its term for planned work. Work items then connect to A/B tests and rollouts, from which Spotify could attribute back how a given PR contributed to user value. Gustavsson said the company was trying to build those connections at the time.